**We already pull local session data from the Compliance API. Would Claude in Chrome transcripts need a separate key or endpoint?**

Neither is needed. Since September 18, 2026, the Compliance API's local session endpoints, which cover sessions on users' machines, also return transcripts of Claude in Chrome sessions. You authenticate with your existing Compliance Access Key, and the scope involved is `read:compliance_user_data`.

To recognize these sessions, look at `product_surface`: Claude in Chrome sessions have the value `claude_in_chrome`. If your integration handles only a fixed list of `product_surface` values, add that one.

Two conditions apply. Support for Claude in Chrome transcripts is in beta, and it is offered for Claude Enterprise organizations.